**Running YOLO predictions on images, video and streams**

To run an Ultralytics YOLO model on an image, a video, a webcam or a stream, a user can turn to Platform Predict or a dedicated endpoint in Ultralytics Platform, or call prediction from the command line or Python:

```
yolo predict
```

```python
model.predict()
```

Testing, running and deploying inference in these ways is handled, in the Ultralytics YOLO plugin for Claude, by the skill `yolo-inference`.